**How do I get a history, in order, of what happened over several Cowork sessions?**

Use the `timeline-report` skill from the Cowork Memory plugin. It generates a chronological report of what happened across sessions. The plugin's Claude marketplace listing says the skill is for requests such as "what have we done this week", "give me a history", "summarize what happened" or "what changed recently". Cowork Memory is a plugin that provides persistent memory across Cowork sessions, and `timeline-report` is one of the seven skills that it includes.